**`managedMcpServers` in a Claude Desktop bootstrap response**

`managedMcpServers` entries returned by a bootstrap server, an organization's endpoint for per-user Claude Desktop configuration, aren't restricted by transport. Remote `http` and `sse` servers, local `stdio` commands, and the built-in `microsoft365` and `websearch` connectors can all be delivered. A `stdio` entry names a command that runs on the device, so a bootstrap response can start local processes. The app drops entries whose server URL or OAuth authorization-server URL is loopback or non-HTTPS, and the desktop log records which keys were dropped and why.

```json
{
  "managedMcpServers": [{ "name": "internal-tools", "url": "https://mcp.example.corp/sse", "transport": "sse" }]
}
```